# Threat model: who gets to speak as the operator

A `role: "system"` entry in the Claude API's `messages` array carries authority. On a model that accepts system messages, Claude treats it as coming from the operator, the party that builds the application. This is what makes it useful on models with preserved thinking, where the top-level system prompt has to stay fixed and instructions change by appending:

```json
{ "role": "system", "content": "Plan mode is off. You can edit files." }
```

**Threat.** Indirect prompt injection: someone who can edit a file or stored memory plants instructions there, and the application forwards that text to Claude.

**Test.** For each file, ask whether the user would expect Claude to trust it.

| Text | Where it may go |
|---|---|
| Instruction file that only the operator controls | A system message, loaded once, with each updated version appended |
| File the user expects Claude to follow | A user message |
| File or stored memory the user wouldn't expect Claude to trust | Only a `tool_result` block, the first version included |

**Prohibited placements.** Text in the last row, for example an `AGENTS.md` or `CLAUDE.md` that other people can edit, stays out of system messages and out of the text of user messages. In new conversations, it also stays out of the top-level `system` parameter.

**Residual risk.** Operator authority is not enforcement. A system message doesn't guarantee that Claude follows an instruction, so a limit such as read-only mode belongs in the code that runs the tools.